**Q: I run infrastructure at a bank. How is Claude supposed to reach our internal systems on AWS while staying isolated?**

Through private endpoints in your VPC, the virtual private cloud that holds your AWS resources. According to Anthropic's financial services guide to building autonomous AI agents, Amazon Bedrock's private endpoints in a customer's VPC let a financial institution connect Claude to internal systems while maintaining complete isolation. The guide calls that isolation critical for sensitive use cases, and its example is anti-money laundering analysis. It makes this point alongside its statement that Bedrock, AWS's fully managed service, keeps a customer's data within the customer's secure AWS environment.